A chain of two dependencies decides whether an Okta organization is ready for Claude API Workload Identity Federation. First, the token that a workload exchanges with Anthropic must come from a custom authorization server, because the org authorization server's tokens cannot be validated externally. Second, custom authorization servers are available only when a particular Okta feature is turned on for the organization. That feature is API Access Management.